Setting `client_tool_results` to `{"type": "none"}` in the `url_sources` parameter of the Claude API's web fetch tool removes every client-side tool result as an origin of fetchable URLs. This is broader than excluding a single code runner. It is useful because other client-side tools can also return text Claude wrote, such as an error message quoting the tool's input.

```json
{
  "type": "web_fetch_20260318",
  "name": "web_fetch",
  "url_sources": {
    "client_tool_results": { "type": "none" }
  }
}
```